An aviation-maintenance software vendor installs its manual-lookup tool in whichever cloud each airline already uses. Mechanics need to see the manual passage behind every answer. The team has written its own quote matcher, fearing that a built-in option would exist on only one provider.

Claude's citations feature, which returns the exact passages supporting each claim, has broad coverage. It is available through the Messages API, for all models, on these platforms:

- Claude API
- Amazon Bedrock
- Amazon Bedrock (bedrock-runtime)
- Claude Platform on AWS
- Claude Models on Google Cloud (Anthropic managed)
- Claude Models on Google Cloud (Google managed)
- Microsoft Foundry

Its status is stable on all seven. For airlines on any of them, the team can send each manual as a `document` block with citations enabled and display the returned `cited_text`. Managed Agents is the exception to plan around, because citations are not available there.